During a code freeze, Helena wants her team's migration skill to refuse to start. The skill runs four shell commands as it loads, and blocking only one leaves the skill loaded with partial output.

Claude Code's `PreSkillShellCommand` hook (v2.1.332 or later) runs before these injected commands. A normal block, such as exiting 2, skips one command while the skill still loads. Returning `continue: false` stops the whole invocation:

```json
{
  "continue": false,
  "stopReason": "Migrations are paused during the freeze"
}
```

Invoking the skill then fails with `Operation stopped by hook: <stopReason>`, showing Helena's text. None of the four commands runs, even if the hook returns this answer only for the last one, because Claude Code collects the hooks' answers before it runs the first command.